Halfway through a long answer about pest-control chemicals, a garden-center chatbot on Microsoft Foundry (hosted on Azure) stops with a refusal. The developer's workaround throws away the partial text and starts fresh on another model, which writes the whole cached product catalog to a second cache.

Fallback credit addresses both losses. The refusal returns a `fallback_credit_token`; a retry that sends it pays the read price for what the first model read from cache, and the token can also let the second model finish the partial answer.

Microsoft Foundry (hosted on Azure) offers the feature in beta, through the Messages API, on four models: Claude Opus 5.5, Claude Opus 5, Claude Sonnet 5.6 and Claude Sonnet 5.5. The developer sends the `fallback-credit-2026-07-01` beta header on both requests and repeats the prompt, tools and thinking blocks exactly on the retry.